A front-end contractor faces dozens of complaints from her project's automated code checker and wants them cleared without a redesign. The sample `fix-lint` skill covers this case. It is one of three skills in the `code-quality` template of the create-cowork-plugin skill, found in the cowork-plugin-management plugin of Anthropic's knowledge-work-plugins repository. It is meant for requests like "fix lint errors", "clean up linting" or "auto-fix my lint issues".

The skill tells Claude to run the linter, the tool that reports those issues:

```
npm run lint -- --format json 2>&1
```

Claude is then to parse the output and treat each issue by kind. For auto-fixable issues, it applies the fix directly. For manual-fix issues, it makes the correction following project conventions. Issues that require architectural changes are skipped, so those remain for the contractor to handle. After all fixes, the skill has Claude run the linter again to confirm clean output.